**Q: If a user's mod auto-approves Claude's tool calls in Claude Code, does that override our deny rules and hooks?**

By default it doesn't, as long as the built-in guard (`sec-default@builtin`, the policy mod that loads ahead of user mods) is loaded. When a user's mod approves a call that Claude makes, three outcomes hold:

- A call refused by a `deny` rule stays refused.
- A call that an `ask` rule would prompt for still prompts.
- A call blocked by a `PreToolUse` hook stays blocked.

It doesn't matter which settings file contains the rule or hook. These outcomes concern Claude's calls. Calls that the mod makes itself, such as `$.fs` or `$.tool.call` calls, can skip your checks.